**Package `com.anthropic.core.opentelemetry` in the Anthropic Java SDK**

`com.anthropic.core.opentelemetry` holds the Anthropic Java SDK's OpenTelemetry configuration classes `OpenTelemetryOptions`, `OpenTelemetryContentMode` and `OpenTelemetryRequestOptions`. The `RequestOptions` class, which carries the options of one call, is not in that package. It lives one level up, in `com.anthropic.core`. A file that uses all four classes has these imports:

```java
import com.anthropic.core.RequestOptions;
import com.anthropic.core.opentelemetry.OpenTelemetryContentMode;
import com.anthropic.core.opentelemetry.OpenTelemetryOptions;
import com.anthropic.core.opentelemetry.OpenTelemetryRequestOptions;
```